**Our app mixes Messages API calls, file uploads, batches and Claude Managed Agents. Which of those does EFS reach?**

In a workspace configured for Enterprise Frontier Safeguards (EFS), the beta Zero Data Retention offering, requests to the Messages API are covered regardless of which model they call.

Coverage stops at data that Claude Platform features store for their own use. From your list, that puts Files API uploads, Batch API results, and Claude Managed Agents sessions outside EFS. Code execution containers are another example. The exclusion holds even when the feature's data arises within a Messages API request, so being part of a covered call doesn't bring feature-stored data under EFS. Those four are examples of the rule and not necessarily the full set.